**We have a small HTTP wrapper in a language with no official Anthropic SDK. It already sends basic messages to Claude. What must change in it for tools and prompt caching?**

The JSON body is what changes. Anthropic's raw HTTP examples for tool use and for prompt caching both call the regular Messages endpoint, `https://api.anthropic.com/v1/messages`, with the same three headers as a basic request:

```bash
-H "Content-Type: application/json" \
-H "x-api-key: $ANTHROPIC_API_KEY" \
-H "anthropic-version: 2026-10-21"
```

Each feature is switched on by a body field. Tool use comes from a `tools` array that describes the tools Claude may call. Prompt caching comes from `cache_control`, such as `{"type": "ephemeral"}` on the block that ends your stable prefix. Your wrapper can keep its URL and headers and just let callers pass those fields through.